Letting Claude learn that a PHP tool failed needs no extra code when you use the Claude API's beta tool runner: an exception from the `run` closure becomes a tool result flagged `is_error: true` and is sent without your involvement. Reading or swapping out that error text is a different matter, since PHP's runner currently keeps tool results hidden until they are already appended. That job calls for the manual pattern built on `pushMessages()`.